Reviewing a colleague's Ruby chatbot, Elena sees an output limit of 10000 tokens and proposes cutting it to a few hundred, since the replies are only a paragraph long.

The number comes from the Ruby Model Context Protocol (MCP) client tutorial, which defines three constants inside its `MCPClient` class:

```ruby
ANTHROPIC_MODEL = "claude-haiku-5-5"
MAX_TOKENS = 10000
MAX_TOOL_TURNS = 10
```

The generous limit is deliberate. `claude-haiku-5-5` thinks adaptively unless told otherwise, and `max_tokens` caps the thinking plus the reply together. A limit sized only for the visible paragraph ignores the thinking, so `MAX_TOKENS` leaves room for both. `MAX_TOOL_TURNS` is a separate cap: it limits to 10 the rounds in which the client runs requested tools and calls Claude again. Elena leaves `MAX_TOKENS` at 10000.